An escape-room company uses a bot to write puzzle hints. Its developer wants to copy an ID from the web console, but a Google page refuses him, shows `access_not_configured`, and offers a way to request access.

This is Google's "Access blocked" page, which can appear when someone opens the Claude Console for Claude Models on Google Cloud (Anthropic managed). It shows an error code such as `access_not_configured` or `admin_policy_enforced`. It can also display a message from the administrator or a way to ask for access.

Removing the block is a job for a Google Workspace or Cloud Identity administrator with the **Service Settings** privilege, who allows the Claude Console app in the Google Admin console under **Security > Access and data control > API controls**. If the developer requested access, the administrator clicks **Apps pending review** there, points to the app, and clicks **Configure access**.